**Q: I assumed Claude Code makes one attempt and hands me whatever came out. Is that right?**

No, it doesn't stop after a single attempt regardless of the outcome. Claude Code works in an agentic loop, a cycle of gathering context, acting and verifying results, and the verification step has two possible outcomes. When the results achieve what your prompt asked for, Claude finishes and waits for your next prompt. When they fall short, it loops back and tries again, and it keeps doing so until the results are complete and verifiable. If you ask for a fix and the first edit doesn't meet the goal, the check sends Claude back for another pass.